The `Home:` line in `content-calendar.md` records where a business owner views the calendar kept by the social-content-engine skill, part of Anthropic's Small Business plugin. It can name Notion or Trello, and the matching connector may not be available on a given run. In that case the skill instructs Claude to keep the file current, deliver the artifact view, and say that the named home was skipped and why. Claude is told not to clear the line.